An LLM gateway exported in a shell, through `ANTHROPIC_BASE_URL` and related variables, gets to a Claude Code background session only if the supervisor was launched from a shell exporting that same gateway. When that holds, `cd` into the folder Claude Code named, in a terminal with those exports, and run `claude respawn <id>`; the session comes back from its saved conversation. When it doesn't hold, restart the supervisor from that terminal and repeat the respawn. This sequence resolves the message that begins "No LLM gateway".